`legal-builder-hub`, a Claude for Legal plugin, has a trust layer whose rationale Anthropic's README for the repository spells out. Registries such as LegalOps Consulting's `lpm-skills` and Lawvable already list dozens of community legal skills, the README says, but nobody certifies them. It warns that a lawyer who installs a random skill from GitHub is installing code that runs with access to their matter files, their practice profile and their research connectors.